The `session_thread_id` field decides how far a `user.interrupt` event reaches in a Claude Managed Agents (beta) multiagent session, where a coordinator agent and its subagents each run in their own thread. With the field present, the interrupt targets the one thread it names. With the field absent, every non-archived thread is interrupted, and the primary thread is among them. If the agent has dynamic workflows turned on, separate rules determine what the interrupt does to open workflow runs and to their threads.